**Q: I'm new to subscription contracts and I keep worrying about getting our data back when we leave a vendor. What does Anthropic's commercial-legal plugin have Claude look for there?**

The plugin's saas-msa-review skill, in the claude-for-legal repository, frames leaving a vendor as "when (not if)". Its data portability and exit check compares five elements with your team's playbook:

- Export format: open/standard, proprietary-but-documented, or "commercially reasonable"
- Export availability: self-serve anytime, on request during the term, or only at termination
- Post-termination access: days available to export
- Export cost: free, T&M, per-GB or per-record
- Deletion certification: certified on request, none, or vendor retains derivatives

It treats vendor retention of "anonymized" or "aggregated" derivatives as a material position. Claude is to confirm the team's stance and flag it either way.